Patching every operational problem with its own point solution is the approach that leading financial services teams are setting aside, Anthropic reports. In its place they are putting AI agents to work on challenges that are connected to one another, with the agents operating inside the constraints that already exist. The claim appears under the heading "How autonomous AI agents change the game" in Anthropic's financial services guide to building autonomous AI agents.